To make Anthropic trust an external OpenID Connect (OIDC) identity provider for workload identity federation (WIF), an organization admin registers that provider as an issuer. An example is the GitHub Actions issuer at `https://token.actions.githubusercontent.com`. The registration belongs to the organization. In the Claude API this is done with a POST request to `/v1/organizations/federation_issuers`, the beta Create Federation Issuer endpoint, authenticated with an `org:admin` OAuth access token rather than an Admin API key.